An identity engineer is sizing her company's token service. A busy support channel will have Claude calling an internal API hundreds of times an hour, and she wants to know whether each call means a new token request.

With an authorization server connected through Claude Tag's federated agent access, it doesn't, provided the token's lifetime is in the right range. When `expires_in`, the lifetime her server reports for an access token, is between 5 minutes and 1 day, the token is reused until about five minutes before it expires. Tokens shorter than 10 minutes are reused until half their lifetime has passed. This is current behavior and may change.

A one-hour token is therefore reused for about 55 minutes, and an eight-minute token for four. Outside the range of 5 minutes to 1 day, the token isn't reused.